Paying 19% more for a different orchestrator bought about the same score on Anthropic's internal defect-search benchmark, where Claude Fable 5.2 replaced Claude Opus 5.5 in the delegating role. The gains appeared without delegation: 1.6 to 5.9 points over Opus 5.5 alone at `high` (1.5 to 2.4 times the cost), and 3.2 to 7.5 points over Fable 5.2 with Claude Sonnet 5.5 subagents (2.2 to 3.4 times the cost). Both ranges describe Fable 5.2 running alone, from `low` to `high` effort.